A security director is drafting a memo that would block all AI tools at his company, hoping that a ban settles the matter. A colleague warns him that staff may simply go around it.

Joe Tustin, Principal Technologist, Applied AI at the cybersecurity company Cyera, made that argument in Anthropic's Cyera case study: "Saying no AI is not a strategy. You end up with people that use AI on their own, completely outside their company's network." The case study says Cyera's own customers show the pattern, with employees who lack an AI tool at work finding one anyway, without their security team's oversight. Tustin's answer to this shadow AI was that companies "need to give them a sandbox environment to test in." Cyera itself rolled out Claude Cowork to the entire company.